**Where the JSON schema goes in a tool definition**

Karim develops software for a catering company. He has written a JSON schema for the recipe data he wants from Claude on Amazon Bedrock, but he is unsure how to wrap it so that it becomes a tool.

A tool schema for Claude on Amazon Bedrock has an outer `toolSpec` object holding `name`, `description` and `inputSchema`. The JSON schema itself sits under the `json` key inside `inputSchema`. It uses `"type": "object"`, a `properties` map that gives each field a type and a description, and a `required` list of field names. In Python:

```python
recipe_details_schema = {
    "toolSpec": {
        "name": "recipe_details",
        "description": "Extracts key information from a recipe",
        "inputSchema": {
            "json": {
                "type": "object",
                "properties": {
                    "dish": {
                        "type": "string",
                        "description": "The name of the dish"
                    },
                    "ingredients": {
                        "type": "array",
                        "items": {"type": "string"},
                        "description": "List of ingredients"
                    }
                },
                "required": ["dish", "ingredients"]
            }
        }
    }
}
```

When Claude calls this tool, its arguments carry the recipe data in that structure.